A backend developer at a weather data startup pastes hourly error numbers into a prompt and asks a model whether anything looks wrong. She plans to automate that and let the answer decide when an investigation begins.

The monitoring loop in Claude Academy's AI-native SDLC playbook divides the work differently: detection stays entirely deterministic, with no model involved. The service owner or platform engineer writes a detection script, which is version controlled and unit tested. It typically computes the mean and standard deviation over a rolling window and applies rules, Western Electric or similar, so that it catches slow drift as well as spikes. Those figures define control bands, ranges around the metric's normal level. The script watches production and invokes Claude when a band is breached. Claude's part comes afterward, diagnosing the anomaly and writing up what it finds.